**What the Valuation Reviewer plugin includes**

Valuation Reviewer, a plugin in the Claude marketplace on claude.com, comes with four skills and one further component. The skills are `ic-memo`, which drafts investment committee memos; `portfolio-monitoring`, which tracks portfolio company performance against plan; `returns-analysis`, which builds IRR/MOIC (internal rate of return and multiple on invested capital) sensitivity tables; and `xlsx-author`, which produces a .xlsx file on disk. Listed apart from them is a component named `valuation-reviewer`, which handles a fund's quarter-end portfolio valuation review.